When a developer running Claude through the API needs to locate one particular piece of content that violated Anthropic's rules, the search happens in the developer's own systems and depends on having something to look the content up by. Anthropic's suggestion for this situation is to keep an ID connected to every API call. Per-call ID storage belongs to the Basic tier, the first of Anthropic's four tiers of API safeguards.